Out of habit, Luca is about to mint a GitHub token for a new bot workflow, as he has done for every automation on his open-source charting project. He assumes Claude needs one to comment and commit.

With the Claude Code GitHub Action, `anthropics/claude-code-action@v1`, he can skip that step. The `github_token` input is optional. When it is left out, the action authenticates as the Claude GitHub app installed at setup. A token is passed only to override that identity.

What Luca's workflow does need is the `id-token: write` permission, which lets the action sign in as the Claude GitHub app. A job that responds to `@claude` comments grants it alongside its other permissions:

```yaml
permissions:
  contents: write
  pull-requests: write
  issues: write
  id-token: write
  actions: read
```